**Decision guide: move everyone to Claude Enterprise, or let users switch?**

An administrator taking Claude Desktop off a cloud provider chooses a single option for the migration:

- **Move everyone.** All users go to Claude Enterprise.
- **Switch at sign-in.** Each user can switch between the cloud provider and Claude Enterprise when signing in.

**What holds under either option.** The cloud-provider app is called Claude (third-party), and its data is never changed or deleted by the migration. Timing is also in the administrator's hands, because no work migrates until the migration is turned on. Users who later see `your other Claude setup` in a Claude Desktop message are reading about Claude (third-party).

**What to do first if everyone moves.** Designs and slide decks are not migrated, and neither are design systems that users added on their computers. All three stay on the computer, in the application-data directory of Claude (third-party). Before moving everyone, have users export the designs and decks they need. A team that builds its presentations in Claude Desktop, for example, should finish those exports before the configuration changes.

**What to tell users about artifacts.** Live artifacts, which are interactive pages, are also left out of the migration. The **Artifacts** page in Claude Enterprise won't list them, which can look like a loss. Their files remain on the computer, by default in `~/Claude/`.